**Planning to upsert Claude Code Analytics API data with (date, email) as the primary key. Any problem with that?**

Yes: later rows would overwrite earlier ones and you would undercount. A record is not a daily total for a person. It describes one combination of dimension values, so an actor (a user or an API key) can have several records for the same day, one for each mix of `terminal_type`, `customer_type`, `subscription_type` and `is_remote`.

Include those fields in your key, or sum before you store. In Python, with `records` holding the `data` items from every page:

```python
sessions = {}
for r in records:
    a = r["actor"]
    who = a.get("email_address") or a.get("api_key_name")
    sessions[who] = sessions.get(who, 0) + r["core_metrics"]["num_sessions"]
```

Adding all of an actor's records gives its daily figures.